The plugin-structure skill's manifest reference, in the plugin-dev plugin of anthropics/claude-plugins-official, lists five maintenance recommendations for a Claude Code plugin. The version gets bumped on changes, following semantic versioning (MAJOR.MINOR.PATCH). Keywords are updated to reflect new functionality, and the description is kept current so that it matches actual capabilities. A changelog tracks version history, and repository links are updated so that their URLs stay current.